Grace is an executive assistant who refreshes her inbox every few minutes for fear of missing something pressing from her manager. She does not write code and would rather just say what she wants.

In the design of the email-agent demo, part of the Claude Agent SDK demos repository (anthropics/claude-agent-sdk-demos), the agent creates the automation from plain language. Grace can ask, "Let me know immediately when boss sends urgent emails". The agent then uses the Write tool to create a listener, a TypeScript script that reacts to an event, in `agent/custom_scripts/listeners/`. For this request the file could be `boss-urgent.ts`.

The file exports two things. The `config` object gives the listener's id, name, enabled state and event, here `email_received`. The `handler` is an async function that examines each email and decides whether to notify her.